**Nobody edited a tag, yet September 2026 totals per `cost_code` value differ from my earlier export. How?**

A recalculation can do that. In Claude usage and cost reports (beta, header `analytics-usage-cost-2026-08-24`), a past month's split by project can be calculated again. Usage from before December 15, 2026 (UTC) that had no project when it occurred can then move into a project for the first time, into a different project, or into the rows with no project.

Tag totals follow the move. The moved usage takes the tag value that its new project had when the usage occurred, which isn't necessarily the value that the project has today. Usage that had its project from the start stays in that project through any recalculation.